**Q: Apple Watch app toggle: logged in the Compliance API?**

Yes. When the setting that turns Claude for Apple Watch on or off for an organization changes, Anthropic's Compliance API records it in the activity feed at `GET /v1/compliance/activities`. Find the `ClaudeOrganizationSettingsUpdated` activity, then look through its `updates` array, the list of settings that changed, for the type `claude_for_apple_watch_enabled`. The entry reports the earlier state in `previous_value` and the new state in `current_value`. Each is an optional boolean that can also be null. Turning Claude for Apple Watch off after it had been on would read:

```json
{
  "type": "claude_for_apple_watch_enabled",
  "previous_value": true,
  "current_value": false
}
```